Troubleshooting a customer-managed key (CMEK) that a Claude Platform workspace can't use starts with the cause. A CMEK is the encryption key stored in your AWS KMS, Google Cloud KMS, or Azure Key Vault. A revoked or disabled key has to be re-enabled, or Anthropic's access to it restored. When the key management service can't be reached, restore access to the service. A deleted key is outside both remedies, since deletion can't be undone.